The Merchkit plugin for Claude audits channel readiness, where a channel is a place the user sells products. According to Merchkit's Claude marketplace listing, the audit shows exactly which attributes a product is missing for Wayfair, Amazon, Google Shopping or any channel the user sells on. It also reports the specific issues to fix.